**Before I kick it off: how big is the end-to-end eval in the Claude Cookbook RAG notebook, and will I see progress?**

The recorded run in the Claude Cookbook retrieval augmented generation (RAG) guide, published July 2, 2024, covered 100 questions at roughly 5 seconds each. It periodically printed a running accuracy, for example:

```
Processed 70/100 questions. Current Accuracy: 0.6429
```

Those figures came from Claude 3 Haiku generating the answers and Claude 3.5 Sonnet judging them, so expect different absolute values on current models. Running the evaluations in full can hit rate limits depending on your usage tier, and you can skip the full end-to-end eval to conserve tokens.